`granting_role_ids` is an optional array of strings in the `authorization_basis` of the Compliance API's `ccr_agent_proxy_credential_created` activity, which records a new Claude Code agent proxy credential. It holds the tagged IDs of the custom roles that granted the actor the per-channel `claude_tag_channel:manage` permission. The array is empty when `via_full_manage` is true, because the organization-wide permission applied and no per-channel grant was evaluated. It is also empty when `via_account_assignment` is true, because no role stands behind a direct assignment. Abridged:

```json
"authorization_basis": {
  "via_full_manage": false,
  "via_account_assignment": false,
  "granting_role_ids": ["rbac_role_01HX..."]
}
```